**Q: Anything in Claude for Financial Advisors for alternatives or estate work?**

Anthropic's Claude for Financial Advisors plugin has one skill for each. The `/alts-brief` skill gives a meeting-ready read on a household's alternative investments, sized against the liquid book. The `/estate-and-tax-brief` skill cross-checks the estate plan against how accounts are actually titled and who the beneficiaries are, and it performs a prior-year tax look-back. It can optionally create CRM follow-up tasks, and as with every write to a client system in this plugin, that step pauses for the advisor's approval.